After adding the ZipRecruiter plugin to Claude, Marguerite stared at the empty message box. She had spent twenty years on a factory floor and did not know how to phrase a request for work to a chat assistant.

The plugin's listing in the Claude marketplace gives three example prompts, all in ordinary language:

- "Find part time warehouse jobs near me"
- "Find remote customer service jobs that pay at least $20 an hour"
- "Apply to the second job"

The first combines a type of job, part time hours and a nearby location. The second asks for remote work with a minimum hourly pay. The third moves from searching to applying by pointing to a job by its position. For that step Marguerite signs in to or creates a ZipRecruiter account.